**A request entry alone does not store anything**

Claude only asks for file operations when it uses persistent memory, and your application is what carries them out. That is why declaring the tool in `tools` is just half of the setup. The other half is handler code on your side that covers each command and rejects any path outside the `/memories` directory (path traversal protection). Read up on that check before writing the handler. These two steps, the entry `{"type": "memory_20250818", "name": "memory"}` plus the handler, enable the Claude API memory tool on Claude 4 and later models.